Saying "8:00 PM on Fridays in New York" to Claude Managed Agents takes two pieces of information: a cron pattern such as `0 20 * * 5` and a zone such as `America/New_York`. Second-level timing cannot be expressed, because the minute level is the finest granularity supported. For a scheduled deployment (beta), the pattern goes in `expression` and the zone in `timezone`, both inside `schedule`. The C# and Go names for the two fields are `Expression` and `Timezone`.